A loop run to bring a Claude-powered app's cost down while quality holds would crown the wrong round if it simply took the highest headline score in the report. Eval hill-climbing avoids this by writing down what is being optimized (a metric or a perf field), its direction, and the metrics to be held, then choosing `best` by that record. A loop that pushes pass rate up at steady cost would store `{"target": "pass", "direction": "higher", "hold": ["cost_usd"]}`. The record is the `goal` field of `_state.json`.